A founder running a small logistics startup has a product idea but no spare engineering team, and she wonders whether two people can get real software into production with AI agent tooling. Pendo's experience is one example. Pendo sells product analytics and AI tools, and it built Novus, a product that detects and fixes usability issues in customer applications. In Anthropic's customer Q&A with Pendo, Chief AI Officer Zain Lakhani described how Novus began: "Novus started as me and our CEO building together. Just the two of us were able to ship production software with the Agent SDK." By his account, the starting team was two executives, and their tool was the Agent SDK. Novus now runs on Claude Managed Agents, a suite of composable APIs for building and deploying cloud-hosted agents at scale.